Nkechi builds an agent orchestrator that shortens long conversations and passes work between agents. To avoid discarding an ID that still points to an open cart, she wrote a script that scans tool descriptions for phrases such as "returns an ID".

Her workaround reflects a gap that SEP-2567 (created 2026-03-11, status Final) acknowledges in the Model Context Protocol (MCP). A state handle, such as the server-minted `basket_id` from `create_basket`, is an ordinary string, and its role is inferred from naming and descriptions.

SEP-2567 says that a follow-up proposal declaring handles explicitly would let orchestrators identify which values are live state, for compaction, hand-off or cleanup, without parsing tool descriptions. Shared JSON Schema `$defs` and a tool annotation on a result field are its example mechanisms. Neither belongs to SEP-2567, so under that design Nkechi's orchestrator has no declared marker to read.